**Interview guide: five questions for the team that owns a Claude API service**

Bring these questions to the first meeting of a cost review, then confirm each answer in the request-building code.

**"Do you hold a credential for the Usage and Cost Analytics API, and does it cover this traffic?"** A no, whether for lack of a credential or because the traffic runs on a cloud platform the reports do not cover, makes the code your substitute for measurement. A yes still sends you to the code, because usage reports cannot show structural facts, and the way requests are built decides which cost levers pay.

**"What large material goes into a request?"** Listen for two answers. One is documentation or a manual inlined into every request. The other is images, PDFs or large files entering the context at full size.

**"Who is waiting when a request runs?"** If a person waits on every response, nothing can batch. Work with nobody waiting is a candidate for batch processing, so ask the team to name it.

**"How did you choose the model and the `effort` level?"** Write both values down. Then ask whether either was ever swept against an eval, meaning tried at several settings and scored on the team's own test set.

**"Does a Managed Agents agent start dynamic workflow runs?"** In that feature the agent writes a workflow, and the workflow starts the run's agents, which spend tokens. Read that workflow before changing the agent or the application code around it. The read is a paid model call, so obtain approval for it while you have the team in the room.